To influence all sessions in a repo, a Claude Code learner works with CLAUDE.md, hooks and subagents. To build a capability that can be repeated, the features are Skills, slash commands and MCPs. The starting point is simpler: state a single clear goal, let a single agentic run happen and review the result, practicing prompt clarity, file references and model selection. Anthropic's Claude Code curriculum labels these stages Lasting, Middle and Basic respectively, its three durability levels.